The community theater's spring production has closed, and its volunteer developer wants Claude gone from the show's backstage Slack channel tonight. He switches the safety argument off in his working copy, runs `terraform destroy` straight away, and watches the plan fail anyway.

The Anthropic Terraform provider takes a Claude Tag channel's `deletion_protection` value from state, and his edit exists only in configuration so far. State still says `true`. The removal therefore needs two separate applies. First, apply this change to the `anthropic_beta_claude_tag_slack_channel` resource on its own:

```hcl
deletion_protection = false
```

Then remove the channel in a later apply. A single apply cannot do both jobs. The removal deletes the channel's sessions and memory permanently. Claude Tag's API is a beta offered only to Claude Enterprise organizations.